A CTO is tired of re-evaluating AI vendors at every model release and asks what would justify a lasting commitment. Deepgram's VP of Engineering, Kris Efland, located the answer outside the model itself: "Claude is the only frontier model where the surrounding system is good enough that we've reshaped our own infrastructure around it." The differentiator, in his view, is the ecosystem of Claude Code, Cowork, MCP (the Model Context Protocol), skills and subagents. The speech-model company acted on that opinion in a concrete way. It open-sourced a terminal API so that agents could drive terminal I/O directly, which meant changing its tooling to suit the agent and not the other way around. Anthropic's case study on Deepgram reports both the claim and the change.